**Q: Could someone show the AWS and Google Cloud provider blocks for Claude side by side? And can I reuse my Anthropic `profile` in them?**

Here are both for the `anthropics/anthropic` Terraform provider (beta), using variables you declare yourself. For Claude Platform on AWS:

```hcl
provider "anthropic" {
  platform       = "aws"
  aws_region     = var.aws_region
  aws_account_id = var.aws_account_id
  workspace_id   = var.workspace_id
}
```

For Claude Models on Google Cloud (Anthropic managed):

```hcl
provider "anthropic" {
  platform             = "google_cloud"
  google_cloud_project = var.google_cloud_project
  workspace_id         = var.workspace_id
}
```

The `profile` argument can't be reused, because both platforms refuse it, and they refuse `organization_id` too. The provider authenticates with the cloud's own credentials there instead of Claude API credentials. Fewer resources are available on these two platforms, so confirm in the Terraform provider docs that the ones you need are offered.